`FORWARDED_TO_ENG` is the label that the `forward_bugs_to_engineering` action puts on the customer's original bug report. This action is an example one-click operation in the TypeScript email-agent demo of anthropics/claude-agent-sdk-demos. Its handler applies the label with `context.addLabel`, a method of the `ActionContext` called with the email id and the label name. The call comes after the awaited `context.sendEmail` that forwards the report.

```typescript
// Add label to original email
await context.addLabel(emailId, "FORWARDED_TO_ENG");
```